**When the redemption service is the problem, not the request**

Sometimes a Claude retry that carries a refusal's fallback credit token (beta) goes uncredited because redemption itself is unavailable. A 529 status in that situation is how the `strict` redemption mode responds. A normally priced response is how `best_effort` mode responds. Editing the body is not the fix when the token simply couldn't be checked: resend the same request within 5 minutes of the refusal. The outcome reason for an unchecked token is `temporarily_unavailable`.